`option.WithHeader`, from the `option` package of the Claude API Go SDK, sets a header on the client, and one use for it is an API key that is not scoped to one workspace. In that case the header name is `"anthropic-workspace-id"` and its value is the workspace id, shown here by the placeholder `"wrkspc_..."`. The option is handed to `anthropic.NewClient` at initialization.

```go
client := anthropic.NewClient(option.WithHeader("anthropic-workspace-id", "wrkspc_..."))
```